**Turning the agent toolset off by default on Amazon Bedrock**

Tools in the `agent_toolset_20260401` toolset are available to Claude by default, because the switch that governs them is true when unspecified. For a Managed Agents agent on Amazon Bedrock managed with the Anthropic Terraform provider, that switch is the optional Boolean `tools.agent_toolset_20260401.default_config.enabled` on `anthropic_beta_bedrock_agent`. One caution applies: deleting the line later leaves the current value in place, although an edit to the list entry, or a move of it, can reset the value.

```terraform
tools = [{
  agent_toolset_20260401 = { default_config = { enabled = false } }
}]
```